With only two people on its safety rota, a startup selling a network-monitoring assistant has no time to integrate another API. The pair have investigated the messages that Anthropic flagged, and they want to report back using only their storage bucket.

Enterprise Frontier Safeguards (beta) allows this. Anthropic's request to investigate a set of messages is called a Safety Case, and a team that doesn't use the Safety Cases API answers it with a response file. This JSON file goes in the Case bucket and tells Anthropic that the team investigated and what it found. On Amazon S3 it belongs at `review-responses/<case_id>.json`, and Google Cloud Storage adds `<organization ID>/` in front.

Anthropic won't say when the file is invalid. The pair should check it themselves against the validity rules, which cover path, fields, categories, item IDs, format, size and encryption.